Users of a genealogy app mostly ask for quick spelling variants of surnames, then occasionally need three conflicting census records untangled. The developer wants Claude to work harder only from that point on.

In beta, the Claude Messages API accepts an effort-only system message: an entry in `messages` with `role: "system"`, empty `content`, and nothing set but `output_config.effort`. It changes the effort level partway through the conversation on a model with mid-conversation system messages, such as `claude-opus-5-6`. This message may follow any turn, provided it goes after everything already sent.

That freedom ends when a system message with content stands beside it. Consecutive `system` messages are judged together, so the pair follows the content rule: directly after a `user` turn (or an `assistant` turn ending in a server tool result), then either the end of `messages` or an `assistant` turn. Elsewhere, the request gets a 400 error.